Repeating one's research background to Claude, keeping up with new papers and judging a newly released model are three needs that each get a concrete tool: a workspace in which Claude is already familiar with the research, an agent that delivers a weekly report on new papers in the field, and a benchmark of five tasks for checking whether a new model does the scientist's work better. Life scientists construct all three in AI Fluency for Scientists, a beta course on Claude Academy.